**Measuring how long a tool ran in Claude Code**

A hook script that logs tool execution time doesn't need its own timer. After a tool completes, Claude Code can include that time, in milliseconds, in the input to `PostToolUse` hooks under the name `duration_ms`. The figure leaves out waiting at permission prompts and the running of `PreToolUse` hooks. Because the field is optional, the script should handle input where it is absent.